**Worked example: a Senior PM opening in Claude Cowork**

Dana manages a growth team and has approval to hire a Senior PM. In place of a kickoff meeting, she follows Anthropic's "Open a new role" use case for Claude Cowork, an HR task estimated at 10 minutes in which Cowork runs the hiring-manager intake and writes a consistent role spec.

She points Cowork at her `Hiring / Senior-PM-Growth` folder and uses `/recruiting-pipeline`, a skill in the Human Resources plugin. The skill arrives structured to ask the intake questions in sequence and write to a spec template, and its end product is a complete role specification.

Dana can say what the hire will own, the level, and the reporting line. She has not settled two points: the comp band and how flexible the location can be. Because her request ended with "list what's still open for the recruiter," those two items are kept apart from the spec. She finishes with two things:

- a role spec that contains only decided content
- a short list of open items, comp band and location flexibility, to resolve in the live sync with the recruiter

Afterward Dana edits the skill with her feedback. Her version of `/recruiting-pipeline` now includes her intake questions, leveling guide, and spec template. She shares it with the other hiring managers, so each of them runs the same intake and recruiting gets a complete spec ahead of the first call.